A console line such as `[thinking] I need the stock and sales for MUG-7 first.` requires a thinking block, the part of a Claude API response that carries reasoning, to have text in it. A Python agent on `claude-opus-5-6` prints that text like so:

```python
for block in response.content:
    match block.type:
        case "thinking" if block.thinking:
            print(f"[thinking] {block.thinking}")
```

The request setting that supplies the text is the `display` field, passed as `thinking={"type": "adaptive", "display": "summarized"}` in `client.messages.create`.